**After updating Claude Code I started seeing `Bundled MCP server "<name>" was not started: it needs configuration`. Did the update break my plugin?**

The line itself is what's newer. Before v2.1.285, Claude Code skipped a server in this state without showing the message.

It means the plugin includes the server as an MCPB bundle that declares `user_config`, the settings you supply for it. Either a required setting has no saved value yet, or a saved value fails the bundle's own validation, so Claude Code skips starting that server. The rest of the plugin works. For a plugin from a marketplace, supply the values through **Configure** on the **Installed** tab of `/plugin`.